A marketing agency ended a project with a client and removed the rule that let Claude reach the client's asset server from Slack. The account lead asks the developer whether Claude is now cut off from that server.

Removing the rule doesn't settle the question. In the Claude Tag API (beta, Claude Enterprise organizations only), the rule was a domain entry, which allows or blocks Claude's requests to named hosts. Once it is deleted, three things decide whether Claude can reach those hosts: the remaining domain entries, the credentials, and the environment, meaning the sandbox that Claude works in.

To answer, the developer lists the entries with `client.beta.organization.claude_tag.bundles.domains.list` in the Python SDK. That list omits hosts that credentials allow, so she reads the Bundle's credentials too. Finally she checks the environment's network access setting, which applies when nothing matches a request.